The Validate Plugin Marketplace Repository endpoint of the Plugins API (`POST /v1/organizations/plugin_marketplaces/validate_repository`, for Claude Enterprise organizations without HIPAA readiness enabled) answers with a report about a marketplace held in a public GitHub repository. That report covers three things: whether the marketplace's `marketplace.json` file is well-formed, which plugins a synchronization into claude.ai would skip along with the reason for each, and which plugins have warnings.